# Product spec: a model picker that respects EFS features

**Goal.** Our platform offers Enterprise Frontier Safeguards (EFS) on Claude Platform. The model picker in our console should tell an EFS customer whether their approval covers models that normally require data retention.

**Data.** The relevant feature is `data_retention_exemption`, one of the entries in `programs.efs.features` on the customer's user profile. It lets the customer's traffic use models that normally require data retention, and its `status` is `active` or `inactive`.

**Requirement 1: read the feature, not only the overall status.** `programs.efs.status` (`Programs.Efs.Status` in our Go backend) is not sufficient. The `features` field states what the approval covers, and any feature can turn `inactive` while the overall status remains `active`.

| Overall `status` | `data_retention_exemption` | Picker label |
|---|---|---|
| `active` | `active` | Covered by EFS |
| `active` | `inactive` | Approved for EFS, but not covered for these models |

**Requirement 2: refresh when Anthropic signals a possible change.** Our subscribed webhook endpoint receives `user_profile.program_status_updated` when the customer's EFS status might have changed. Anthropic sends it, for instance, when it approves a customer, when it withdraws approval, when a feature becomes `inactive`, and after we end EFS for a customer. On each event, the backend retrieves the profile with `GET /v1/user_profiles/{id}` and recomputes the label from `programs.efs`.

**Acceptance case.** A customer shows "Covered by EFS". Later an event arrives, and the retrieved profile has overall `status` `active` with `data_retention_exemption` now `inactive`. The picker must switch to the second label, even though the overall status didn't move.